**Update Bundle Repositories measures additions against a current read**

Update Bundle Repositories, from the beta Claude Tag API for Claude Enterprise organizations, calls an entry "added" when a current read doesn't return it in the same list. Two cases qualify even though they look like no expansion: replacing `acme/*` with `acme/api`, and sending a name that only an earlier read returned. Every added entry has to be in a connected GitHub organization. When the entry names a single repository, the GitHub App must also reach that repository.